# Design note: using a 1 million token context window in Claude Code

**Goal.** Some of our Claude Code tasks need many files in view at once. For these we want a larger context window, as opposed to a conversation shrunk by compaction (Claude Code's replacement of the history with a structured summary).

**Model choice.** The following models support a 1 million token context window in Claude Code:

- Fable models
- Sonnet 5 and later
- Sonnet 4.6
- Haiku 5.5
- Opus 4.6 and later

Availability varies by plan, so each engineer's plan must be checked before we rely on it. Claude Code also offers `[1m]` model variants that can be selected.

**Risk: compaction well before 1M.** Selecting one of these models does not mean that a session always fills a million tokens first. A session on a 1M model can compact near 400K tokens. Task planning should account for this instead of assuming that the whole window is used before the first summary.

**Risk: gateway aliases.** If we route requests through an LLM gateway, the model ID that Claude Code sees may be an alias. With an alias or any other custom model ID, Claude Code can assume a window size that does not match the real model. The window is correctable for a gateway or custom model ID, and we should make that correction wherever the assumed size is wrong.